An engineer inherits an old reporting script that pulls the tickets in each two-week work cycle from Jira Cloud. She wonders where these calls live, how their paging works, and whether the script should stay as it is.

According to the Jira API reference in the jira-api skill of Anthropic's claude-tag-plugins repository, board, sprint and epic endpoints belong to the Agile API under `/rest/agile/1.0/`. They paginate with `startAt` and `maxResults`. Results are under `.values`, or under `.issues` for issue lists.

Her script calls `GET /rest/agile/1.0/sprint/{id}/issue`, and that needs attention. The `GET` issue-list endpoints for boards, backlogs, sprints and epics are deprecated. The reference says to use the enhanced equivalents under `/rest/software/1.0/` instead, which paginate with tokens.